The Zoom plugin's token management example for the Team Chat API, published among the partner-built plugins in Anthropic's knowledge-work-plugins repository, offers two alternative ways to time a token refresh. An app can refresh "just-in-time", waiting until an API call fails with token expiry. It can instead refresh proactively once this condition holds:

```
now >= expires_at - 60s
```

Here `expires_at` is the absolute expiry timestamp stored for each user, so the proactive refresh begins 60 seconds before that time.